A new maintainer has three questions on his list: why a quote was refused, why a scanned contract produced no text, and how a run is carried along. He wants to know which file to open for each.

The Contract Reasoning server in Anthropic's experimental Claude for Healthcare plugin, under `servers/documents/`, separates these concerns by module. For the refused quote he opens `citations.mjs`, which implements citation verification, the guarantee that an exact quote occurs in its document. For the empty scan he opens `ingest.mjs`, which handles text extraction. It is also the one module where filesystem paths enter the system, through `corpus_register` and `corpus_prepare`. For how a run proceeds on the server he opens `engine.mjs`, which contains the run machinery. All three are plain `.mjs` files with no build step.